A developer supporting a crypto accounting team is watching the GraphQL traffic and sees a lookup of assets, wallets and accounts just before new mappings are written. He wants to know what it is.

It is the enrichment query from Step 7 of `tres-erp-rule-suggestions`, a skill in the TRES Finance plugin for Claude Code. To apply ERP rules, the skill has Claude fetch enrichment data first through the tres-finance MCP server:

```graphql
query {
  erp(limit: 1) {
    results {
      assetClassNames { id name symbol isVerified assetClassId }
      wallets { id address name parentPlatform }
      allAccounts { name value type }
    }
  }
}
```

The query returns asset classes with their IDs, symbols and verification status, wallets with their addresses and parent platforms, and all accounts with name, value and type. After that, Claude calls `mutation { upsertRule(rule: $ruleInput) { status } }` for each rule.